Months ago, Yuki added a GitLab token for Claude and it worked in every channel immediately. Today she added a second one for the hardware team's projects, and nothing changed in their channel. She wonders whether she pasted it wrong.

Claude Tag treats first and later GitLab tokens differently. The first token added from the **Claude's connectors** tab is on in every workspace and channel as soon as it is saved. A later token starts off everywhere and stays off until an admin picks its places.

Yuki opens GitLab's page from the **Claude's connectors** tab in **Organization settings > Claude Tag** and chooses the hardware team's channel under **Assign access**. To confirm, she checks the **Access from** table on that page, which lists the token and shows where it applies under **Used at**.